Couples using a wedding-planning assistant report that it chats normally but cannot look up florists. The developer's logs show the session was created successfully, so she has no idea which of the three vendor integrations broke.

This is expected behavior for the MCP connector in Claude Managed Agents (beta). When an MCP (Model Context Protocol) server is unreachable, or refuses the credential supplied for it, the session starts regardless and can still be used. The failure is reported as an event: the session emits `session.error`, carrying the `mcp_server_name` of the affected server and a `retry_status`.

Her application should read the session event stream and log these events. The `mcp_server_name` value is the `name` given to the server in the agent's `mcp_servers` array, so an error naming `florists` identifies the broken integration directly.